**The Skills API as an availability check**

The Skills API is the part of the Claude API that reports which Agent Skills exist, so a developer can look before using one. Agent Skills are add-ons that give Claude specialized expertise for tasks like document creation. In the Python SDK, with `client` already set up, this call returns every Skill that Anthropic manages:

```python
skills = client.skills.list(source="anthropic")
```

The result contains four Skills: `pptx`, `xlsx`, `docx` and `pdf`.